D&B Finance Analytics can be used with Claude to analyze ownership and corporate linkage. The example prompt in its Claude marketplace listing reads: "Show the ownership structure and related entities for [Company Name]." The user replaces the bracketed placeholder with the company of interest. As with the product's other uses, this one requires a D&B Finance Analytics license.